MCP notifications are meant to be "fire and forget", and asynchronous messaging makes races likely, such as a cancellation arriving after the work is done. To keep both points workable, version 2026-07-28 of the Model Context Protocol (MCP) recommends (SHOULD) ignoring a cancellation that cannot be used. Three kinds of `notifications/cancelled` message count as invalid in this sense: malformed ones, ones for completed requests, and ones whose request ID is unknown.